**What exactly is `cache_creation_input_tokens`, and how big should it be in a chat app?**

In a Claude API response, `usage.cache_creation_input_tokens` is the number of tokens that this request wrote to the prompt cache. Those tokens are billed at the write premium, about 1.25×.

For a steady multi-turn conversation the number should be small compared with the whole conversation. Expect roughly the assistant's previous reply plus whatever input you just appended, since the older history was already cached and is read rather than written. For example, if a user adds a short follow-up question deep into a long chat, the write should cover about the last answer and that question. A value close to the full conversation size on every request means the loop is rewriting history instead of reusing it.